Oskar, a systems administrator at a manufacturing firm, likes to collect every value before opening a setup form. The firm's self-hosted GitHub uses a certificate issued by an internal authority, and he planned to label the Claude Code connection "Manufacturing Engineering GitHub Production".

The guided setup for connecting GitHub Enterprise Server (GHES) to Claude Code, available for Team and Enterprise plans, asks an Owner for these values after **Set up automatically** is selected:

- a display name for the connection, up to 20 characters
- the GHES hostname, for example `github.example.com`
- in an optional field, the CA certificate, for an instance that uses a self-signed or private certificate authority (CA)

Oskar's planned label is too long, so something like "Mfg GitHub" works instead. Because his instance relies on a private certificate authority, he should paste its CA certificate into the optional field.